`jsonSchemaOutputFormat(schema, { transform: false })` switches off schema transformation in the Claude TypeScript SDK's helper for structured outputs, the feature that makes Claude's response follow a JSON schema. With the second argument present, the schema travels to the API unchanged. Omit it, and the helper transforms the schema first.

```typescript
const response = await client.messages.parse({
  model: "claude-opus-5-6",
  max_tokens: 1024,
  messages: [{ role: "user", content: "Extract the contact details." }],
  output_config: {
    format: jsonSchemaOutputFormat(schema, { transform: false })
  }
});
```

A raw schema should set `additionalProperties` to `false` on every object, and unsupported schema features return a 400 error.